**Q: I've shipped a Zoom Video SDK app on Windows using the Canvas API. I assume I can render the same way when I port it to Linux?**

A: No. According to the video-sdk/linux skill in the partner-built Zoom plugin for Claude (GitHub repository anthropics/knowledge-work-plugins), the Zoom Video SDK for Linux has no Canvas API, although the Windows and macOS SDKs do. On Linux the only rendering option is the Raw Data Pipe, which delivers raw video frames in YUV420 format. Windows and macOS offer the Raw Data Pipe too, but there it sits alongside the Canvas API. The skill flags this difference as critical and says that Linux developers must use the Raw Data Pipe and implement their own rendering.